Ordinary requests from a fitness-coaching app succeed, but a new internal script that calls a path starting with `/v1/organizations/` gets a 403. Both use the same service account on Claude Models on Google Cloud (Anthropic managed), the Anthropic-operated Claude API reached through a Google Cloud project.

On this platform a 403 can come from Google, so two Google-side checks come first. The service `claude.googleapis.com` must be enabled on the project, and the caller must have `roles/claude.user` or `roles/claude.admin`. Organization-level routes need `roles/claude.admin`. The service account holds only `roles/claude.user`, which explains why coaching requests pass and the script fails. The developer runs the script under an identity with `roles/claude.admin`, keeping in mind that most of the Admin API is not offered here. If the service and role are both fine, the 403 needs the Claude API's general 403 Forbidden troubleshooting.